Raj is building an onboarding tool for a nonprofit. New volunteers should get access to a whole group of Zoom boards at once, and he has just written code that shares a single board.

Sharing a project in the Zoom Whiteboard API uses a different path. As listed in the Whiteboard reference of the Zoom plugin, a partner-built Claude plugin in Anthropic's knowledge-work-plugins repository, project collaborators live at the plural word `collaborators`:

```
GET    /whiteboards/projects/{projectId}/collaborators
PATCH  /whiteboards/projects/{projectId}/collaborators
POST   /whiteboards/projects/{projectId}/collaborators
DELETE /whiteboards/projects/{projectId}/collaborators/{collaboratorId}
```

GET lists a project's collaborators, PATCH updates them, and POST shares the project to new users. DELETE with a `collaboratorId` removes a collaborator from the project. Raj has to watch the ending, because the path for one whiteboard is singular: `/whiteboards/{whiteboardId}/collaborator`.